**Planning infrastructure here. Which Claude tools need something on my side to execute them?**

Only client tools do. A client tool is any tool your code runs, and it surfaces as a `tool_use` block that you answer with a `tool_result`. That group covers the tools you define yourself and also Anthropic-schema client tools such as the Bash tool.

Server tools, such as web search, are run by Anthropic inside the Claude API. You can observe the call and its result in the response, but you execute nothing and return no `tool_result`. The call looks like this:

```json
{
  "type": "server_tool_use",
  "id": "srvtoolu_01A2B3C4D5E6F7G8H9",
  "name": "web_search",
  "input": { "query": "latest quantum computing breakthroughs" }
}
```